A first-year analyst at an investment bank is handed an empty financial model for a listed retailer and told to fill it from public reports. He has never done it from start to finish and asks what order the work should go in.

The SEC Filings Data Extraction Reference, part of the 3-statement-model skill in the model-builder plugin of Anthropic's anthropics/financial-services repository, sets out six steps for populating a model template with public company data:

1. Locate the filing.
2. Identify the filing currency.
3. Navigate to the financial statements.
4. Map filing line items to model line items.
5. Extract supporting detail from the notes.
6. Meet the historical data requirements.

The currency step sits ahead of any extraction because the reference says to identify the reporting currency before extracting data. The last step asks for a minimum of 3 years of history.